**What the Activity Feed calls channels, Bundles and domain entries**

Looking for the word "Bundle" in Claude Tag event names finds nothing, because the Activity Feed uses other terms. Bundles appear there as proxy profiles. Slack workspaces and Slack channels both appear as agents. Domain entries appear as proxy rules, and so do the hosts and paths that receive a Bundle credential. The Claude Tag API behind programmatic changes is a beta available only to Claude Enterprise organizations.